**Comparison: placing an Agent Proxy request hook on a VM and in Kubernetes**

The self-hosted Agent Proxy loads its request hook, an executable file named `request`, from the folder in `SELF_HOSTED_AGENT_PROXY_HOOKS_DIR`. The two deployment types set this up in different ways.

| | VM | Kubernetes |
|---|---|---|
| Variable is set in | the proxy's systemd service file | the pod spec's `env` |
| Folder | mode 755, `root:root`, such as `/etc/agent-proxy/hooks` | made in the image |
| Hook file | mode 755, `root:root` | mounted from a ConfigMap as the one file `request`, with `subPath: request` and `defaultMode: 0755` |
| Extra setting | none | ConfigMap marked `immutable: true` |

On a VM, root ownership with mode 755 leaves the proxy's account able to execute the hook and unable to edit it.

The same startup checks apply in both places. The proxy refuses to start if any of these is true:

- `request` is something other than a regular file, or has no execute bit.
- The hooks folder, `request`, or a directory above them is group-writable or world-writable.
- One of those paths is owned by an account that is neither root nor the proxy's account.

The hook is a sensitive program on either platform. It sees the `Authorization` header and the bodies of each session's requests, and it is able to read the proxy's files, the proxy's key among them. Deploy only a hook that you trust, and make sure that it neither logs nor stores that data.